A freelance photographer wants more than a one-page site. He pictures a phone app with a server behind it, links to outside services, and paid-only galleries, and he asks whether an AI builder can reach that far.

Anthropic's case study describes Anything making this step with Claude. The startup moved from simple single-page tools to full-stack, multi-platform applications with backends, mobile apps, API and AI integrations, and product paywalls.

Co-founder Marcus Lowe said a baseline level of quality is needed for multi-page, full-stack apps, and that "Claude helped us reach that level of quality." He also credited reliability at scale, which he said "allowed us to focus more on building the agent and solving the full user job rather than just making the AI function."